**Q: How does auth work with `platform = "aws"` in the Anthropic Terraform provider? Can I name a specific AWS profile?**

Yes, `aws_profile` does that. On Claude Platform on AWS, the provider signs its requests with AWS credentials. They come either from the default AWS credential provider chain or from the profile that you name in `aws_profile`.

```hcl
provider "anthropic" {
  platform       = "aws"
  aws_region     = "us-west-2"
  aws_account_id = "123456789012"
  workspace_id   = "wrkspc_01AbCdEf23GhIj"
  aws_profile    = "staging"
}
```

Two conditions apply whichever way the credentials arrive. They must belong to the account in `aws_account_id`, or the provider stops. They also need the permissions laid out in the IAM policies for Claude Platform on AWS, so being in the right account isn't sufficient on its own.